"What to do with this" is a five-step list in the roadmap produced by the `research-start` skill of the legal-clinic plugin (Anthropic's claude-for-legal repository). First, the student starts with a secondary source to get the framework. Second, the student finds and reads the primary statutes and confirms the roadmap's citations are current. Third comes running the searches and finding the leading cases. Fourth, everything goes through a citator to verify it is good law before being relied on. Fifth, once the rule is found, the student runs `/memo` to scaffold the analysis.